**`compact_20260112` and signed compaction blocks**

`compact_20260112` identifies threshold compaction in the Claude API, which belongs to `context_management` along with context editing. It can't run on a request that carries a signed compaction block, meaning the summary plus signature that on-demand compaction (beta, header `compact-2026-09-04`) returns. A second restriction covers the request that asks for such a summary: `context_management` can't be sent alongside the parameter below.

```json
{"compaction": {"type": "summarize"}}
```